**If `create()` returns without an exception in the Anthropic Java SDK, every field on the `Message` has the right type, correct?**

Not by default. When the Claude API returns a response that doesn't match the expected type, the SDK lets the call succeed. `AnthropicInvalidDataException` appears only if your code directly accesses the mismatched property, so a field you never read never triggers it.

For an upfront check that the response is completely well-typed, chain `validate()` onto the call:

```java
import com.anthropic.models.messages.Message;

Message message = client.messages().create(params).validate();
```

Here `client` is your `AnthropicClient` and `params` is a `MessageCreateParams`. The check runs on that line, ahead of any code that reads properties.